**I'm new to Claude extensions. The one called Read and Write Apple Notes has Apple in its name, but I'm guessing it isn't an official Apple product. Is that correct?**

That's correct. The extension's listing in the Claude marketplace on claude.com states: "It is not affiliated with or endorsed by Apple Inc." The word Apple in the name refers to the app that the extension works with, the Notes app on macOS, where it lets Claude create, read, update and list notes. It uses macOS automation features, but that implies no affiliation with Apple Inc. and no endorsement from the company.